**I want to add a host to `allowed_hosts` on a Claude Managed Agents environment that several sessions are using right now. Is it a PATCH, and will it disturb them?**

The method is `POST`, sent to the environment's own path:

```
POST /v1/environments/{id}
```

Sessions that already exist won't be affected. An environment is a template for starting containers, and an update applies only to new containers; existing sessions hold on to the config they originally had. That protects work in progress, but it also means those sessions won't gain the host you added. The same holds in the other direction: if you remove a host or tighten the network policy, existing sessions continue under the earlier settings. Start a new session to pick up the change.